**The result that `interrupt()` produces (Agent SDK)**

`interrupt()`, called during a response in a Claude Agent SDK session, makes that response end with a result message whose `subtype` is `error_during_execution`. This holds for the TypeScript `Query` object and the Python `ClaudeSDKClient`. The session stays open, so Claude can answer a later message in it. A program that interrupts its first response, sends a second message and prints each result's `subtype` shows these lines:

```
Response 1 finished: error_during_execution
Response 2 finished: success
```

In TypeScript, the loop over `query()` throws after an error result on the last response.